**Q: I've read the warnings about Terraform clearing omitted settings on Claude Tag Slack channels. A colleague says `reply_mode` is the exception and survives if I don't mention it. Is that true?**

Your colleague is right. On `anthropic_beta_claude_tag_slack_channel`, a resource of the Anthropic Terraform provider, `reply_mode` keeps its current value when the `settings` argument leaves it out. The five settings that behave the other way are `enabled`, `instructions`, `model`, `environment_id` and `guest_policy`: omit one of them and Terraform clears it, so it is inherited.

`reply_mode` describes how Claude takes part in the channel, and its options are `automatic`, `mention_only`, `always_awake` and `thread`. A stored reply mode can be changed but never cleared, so a caller that wants Claude's default behavior sends `automatic`.